The Apps section of the Claude API's beta organization reference, at platform.claude.com/docs/en/api/beta/organization/apps, documents six endpoints whose paths begin with `/v1/organizations/apps`. They cover three kinds of resource: project tag keys, the values on a tag key's list, and the tags that a project has. The operations are List Project Tag Keys, Get Project Tag Key, List Project Tag Values, Add Project Tag Value, Get Project Tags and Update Project Tags. Four of them use GET and two use POST.

```
/v1/organizations/apps/project_tag_keys
/v1/organizations/apps/project_tag_keys/{project_tag_key_id}
/v1/organizations/apps/project_tag_keys/{project_tag_key_id}/values
/v1/organizations/apps/projects/{claude_project_id}/tags
```